Automatic caching is one of two ways to enable prompt caching in the Claude Messages API. It takes a single `cache_control` field at the top level of the request. The system applies the cache breakpoint, the point where the cached prefix ends, to the last cacheable block and caches all content up to and including that block. As the conversation grows, the breakpoint advances. This mode is best for multi-turn conversations.